**`admin_audit`**

`admin_audit` is where a Claude apps gateway records changes made through its admin API. Every mutation, such as creating, updating, or deleting a spend cap, writes a row with before and after values, and it does so in the same transaction as the change. Each row is attributed to `admin-key:<id>` when the caller used an admin API key, or to `oidc:<sub>` when the caller used a gateway bearer token, where `sub` is the OpenID Connect user ID.